**Do I have to bring my own encryption key for Enterprise Frontier Safeguards? I figured I'd attach one, test it, and detach it if we don't like it.**

You don't have to, and that trial won't work. Among the setup choices for Enterprise Frontier Safeguards (EFS, in beta) on Claude Platform, which are getting access, attaching a customer-managed key, and using customer-owned storage, only the key is optional. Once attached, however, it is permanent.

Attaching a key has side effects as well. It can permanently turn on Access Transparency, the feature that records Anthropic personnel access to the data it covers, and it turns off some features. Review what changes with a key before you attach one.